To record what will be lost when a greenhouse-sensor company retires its pilot-program Slack channel, a developer copies the channel's Terraform block into a notes file. The plan is to rebuild a similar Claude setup for the next pilot from those notes.

The notes would be incomplete. Removing a channel from Claude Tag (Claude in Slack) also deletes configuration that Terraform doesn't show, such as the channel's list of plugins. The developer should open the channel in claude.ai and check it there before destroying the `anthropic_beta_claude_tag_slack_channel` resource.

With Anthropic's Terraform provider, which calls the Claude Tag API (beta, Claude Enterprise organizations only), this check belongs after the apply that sets `deletion_protection = false` and before the resource block is deleted for the second `terraform apply`. The removal can't be undone, and it also deletes the channel's settings, sessions and memory.